Someone keeps sending abusive replies to a freelance designer who takes part in anthropics/claude-code-playground, the GitHub repository of Claude Code examples maintained by the Anthropic DevRel team. He needs to know whom to tell, and he worries about being exposed for complaining. The repository's Code of Conduct says abusive, harassing or otherwise unacceptable behavior may be reported to the community leaders responsible for enforcement, the maintainers listed in the repository's `CODEOWNERS` file. It may also be reported to GitHub using GitHub's content reporting tools. The document states that "All complaints will be reviewed and investigated promptly and fairly." On his second worry, it says all community leaders are obligated to respect the privacy and security of the reporter of any incident.